**Which review files are create-only?**

A print shop franchise syncs review files from its bucket into an internal tool for a Claude-based proofreading service. The sync skips any object name it has seen before, on the assumption that nothing is written twice.

For a customer-held Amazon S3 bucket under Enterprise Frontier Safeguards (EFS) on Claude Platform, the review role's policy backs that assumption for two prefixes only. `ReviewCreatesSummariesAndNotices` covers `review-summaries/*` and `review-notices/*` and requires `If-None-Match`, the header that makes S3 refuse a write onto a taken name. `ReviewWritesCasesNamingTheKey` covers `review-cases/*` and has no such condition, so the sync should not treat a case's name as proof that its content is unchanged.

The two statements agree on the rest. Each demands `aws:kms` encryption with the stack's key ARN, and each excludes sessions whose source identity is `anthropic-efs-review-removal`.